**Four conditions that share one setup status**

A disabled or revoked customer-managed encryption key stops MCP tunnel setup in Claude Enterprise until someone turns the key back on. An archived tunnel can't be restored, so only a new tunnel helps. A tunnel that already holds its maximum of CAs logs `maximum of 2 non-archived certificates` and needs space freed for the new certificate authority. A problem with the organization's configuration goes to the Anthropic account team. The setup component reports all four conditions as status 400.